**Q: An older service of ours sets `budget_tokens` for thinking. I now want to add a mandatory tool call to it. Will they coexist?**

They won't. A request with `thinking: {"type": "enabled", "budget_tokens": 10000}` uses manual extended thinking, and in that mode no Claude model lets you force a call. The `tool_choice` types `any` and `tool` are out, and only `auto` and `none` are supported. Set `tool_choice` to `{"type": "auto"}` and state in the prompt when the tool should be used.

Adaptive thinking (`thinking: {"type": "adaptive"}`) follows another rule. It accepts forced tool use except on models that reject forcing altogether, such as Claude Opus 5.6. Where it's accepted, the forced call skips thinking, so the response opens with the tool call and contains no `thinking` block.